Halfway through styling a dashboard for a landscaping company, a developer is tempted to pick a 1.5rem heading because it looks about right. The artifact style guide of Anthropic's Small Business plugin rules that out: "Keep a type scale and stay on it." The scale is a fixed set of seven text sizes, defined as CSS custom properties:

```css
--text-xs: 0.75rem;   --text-sm: 0.875rem;  --text-base: 1rem;
--text-lg: 1.125rem;  --text-xl: 1.375rem;  --text-2xl: 1.75rem;
--text-3xl: 2.25rem;  /* the one big number on a dashboard, sparingly */
```

There is no 1.5rem step, so the developer chooses a neighbor: `--text-xl` at 1.375rem or `--text-2xl` at 1.75rem. The largest step, `--text-3xl` at 2.25rem, is meant for the one big number on a dashboard and is used sparingly. The smaller steps are `--text-xs` (0.75rem), `--text-sm` (0.875rem), `--text-base` (1rem) and `--text-lg` (1.125rem).